A key created in one Claude Enterprise organization generally stays inside it. `write:claude_code_managed_settings`, a scope of the beta Claude Code Managed Settings API, is an example: it changes settings only in the organization where the key was made. Most Enterprise Admin API key scopes follow that pattern. Reaching beyond the creating organization is possible only for keys with an audit scope, group scopes, or Compliance API scopes.